Some organizations need Claude to follow their team's particular methodology, or to hold every interaction to identical standards. Others have processes with several steps that they want chained and automated, or proprietary methods that they want kept secure. All four needs point to the same feature: custom skills, the specialized expertise packages that an organization creates for Claude, as opposed to Anthropic's pre-built Excel, PowerPoint and PDF skills.